**Q: How does ABC Legal tell whether an agent is worth what it costs?**

ABC Legal tracks an efficiency ratio: the value an agent delivers measured against what it costs to run. Every one of its Claude Managed Agents reports its own value, in hours and dollars, to a data warehouse on each run. According to Anthropic's August 17, 2026 customer story, the agents follow a J-curve. They often start underwater while they are new and running larger models. They flip positive as the team writes evals, moves to cheaper and faster models, and trims tokens.